**Q: Our secrets tool already updates the Secret for our Claude Enterprise MCP tunnel on Helm. Surely the running pods pick up the new connect token on their own?**

A: They need a restart, because the tunnel client reads the connect token at startup. With a secrets tool in charge, you keep the same Secret. Have the tool write the new token, then confirm that the Secret holds it. To restart the pods, set `tunnel.tokenVersion` in your values to any new value and apply the change. The install has switched once no old pod is left and each new pod is Ready, meaning connected to Anthropic. The old token should stay active until no install uses it.